Section, an AI workforce transformation company that uses Claude, had set two upskilling targets at the time of Anthropic's case study. It planned to upskill 100,000 employees on AI in that year. For the following year, its plan was to reach one million employees. The case study presents both numbers as plans, not as completed results.